`message_param`, the RBS alias written in full as `Anthropic::Models::message_param`, changed meaning in v2 of the Claude API Ruby SDK (API version `2026-10-21`). RBS is Ruby's type signature language. Earlier the alias described the hash form of a message, and now it is the union of the user, assistant, and system message classes. Use it in place of `Anthropic::MessageParam`, since a value with that type has no `role` or `content` in RBS. The beta alias is `Anthropic::Models::Beta::beta_message_param`.